**Code review: a shell script that provisions an EFS bucket with Terraform**

A pull request adds this script to create the Amazon S3 bucket used by Enterprise Frontier Safeguards (EFS). Its Terraform file was pasted from Anthropic's documentation into the shared `infra/` folder, and the job runs as an IAM role named `anthropic-efs-deployer`.

```bash
cd infra
terraform init
AWS_REGION=us-east-1 terraform apply -var "bucket_name=<bucket name>" \
  -var "organization_id=<organization id>" -var "region=us-east-1"
```

**Comment 1: wrong copy of the file.** The published `customer-bucket-setup.tf` exists to be read. It contains `o-xxxxxxxxxx` in place of Anthropic's AWS organization ID, so it must not be deployed. Replace it with the file that the Claude Console provides, and apply that file without edits. It creates one bucket for retained data, transcripts and review files, a KMS key that encrypts the bucket, and seven IAM roles.

**Comment 2: shared folder.** Move the file into a directory that contains nothing else. A second bucket would get a directory of its own.

**Comment 3: versions and credentials.** Confirm that the runner has Terraform 1.5 or later and `hashicorp/aws` within `>= 5.0, <= 6.75.0`. Any provider version beyond that range has to be tested first. The credentials must belong to the AWS account that will own the bucket, and someone must read each plan before it is applied.

**Comment 4: region.** Anthropic recommends us-east-1, but compare it with the Console's command. If that command names a different region, use it in both places, since "Test setup" fails for a bucket outside the region entered in the Console. Add a final step to press "Test setup" once the apply finishes.

**Comment 5: role name.** Rename the deployer. The bucket policy refuses roles whose names begin with `anthropic-efs-`, apart from pathless roles in this account named `anthropic-efs-`, the setup's 20-character digest and a hyphen. Keep that string out of the deployer's name and path.